Tabular data from sources such as `IEnumerable`, `IQueryable` and EF Core can be bound to the DevExpress Blazor Grid, known in code as `DxGrid`. This full-featured data grid works in Blazor Server, WebAssembly and Hybrid apps. A developer doing that binding with Claude can use the DevExpress Blazor Components marketplace plugin, whose skill for building and configuring the grid is `devexpress-blazor-grid`.